# Decision guide: keep, replace or add when taking orchestration mode to production

Orchestration mode is a pattern built on the Claude API, not an API parameter: a session-level switch under which the model hands substantive work to parallel subagents through an orchestration tool. Anthropic's Python example uses `claude-opus-5-6`, names the tool Workflow, and relies on mid-conversation system messages, which need a supporting model and platform. The example is intentionally minimal, so each part deserves a decision before it handles real workloads.

**Should the prompting be redesigned?** No. Keep the mode reminders (system messages for entry, periodic refresh and exit) and the standing consent, which is the wording in the tool description that authorizes workflows without asking first while the mode is on.

**Are journaling and verification only for demonstration?** No. Journaling of subagent results and the verification wave, a second set of subagents that checks the first set's output, also carry over as they are. Hardening effort goes into the execution substrate around all four patterns.

**Is the journal's storage adequate?** Replace it for real workloads. The example writes to a local JSON file. Durable journaling calls for a store that outlives process restarts and tolerates concurrent writers spread across machines.

**Do the existing caps protect the quota?** Only in part. `MAX_TOTAL_SUBTASKS` applies to a single Workflow call. Add a count of all subagents launched during the session, with a hard ceiling that the harness refuses to cross, so that a runaway plan cannot drain the quota.

**What is the usual list of additions?** There are three: budget enforcement and durable journaling as described above, plus sandboxed orchestration scripts, meaning short model-written programs executed in an isolated interpreter.